Maybe 10,000 n8n workflows against millions of TypeScript code files: that was JP van Oosten's estimate of what models had seen, and his explanation of why direct JSON generation went badly. Van Oosten is Engineering Manager of n8n's AI team. Writing a whole workflow's JSON in a single pass demanded simultaneous grasp of the entire schema, every node definition and all the connection logic. This one-shot method was the first approach n8n tried for its Claude-powered AI Workflow Builder.